**Requests held back for a missing token claim**

A developer whose token has no claim matching the upstream's `session_name` won't have requests routed through that upstream by the Claude apps gateway. For example, this happens with `session_name: email` and a token that lacks the email claim. The operator log names two remedies. One is to set `oidc.email_claim` in the identity provider section of `gateway.yaml`. The other is to name AWS sessions by user ID, which is what `session_name: sub` in the `assume_role` block does.